**Q: I came back to an old cloud session in Claude Code on the web that's no longer running. Do I have to get it going somehow before I can look at a file?**

You can go straight to the file. In Claude Code 2.1.334 (December 1, 2026), opening files in a cloud session that isn't running was improved for Claude Code on the web. Two controls became able to start the session and then open the file:

- file links in the chat
- Open file in the Changes pane

Keep in mind that the order is start first, open second, so using either control on a cloud session that isn't running can start that session.